Non-promptable offerings are a special case in Claude Platform's zero data retention (ZDR) eligibility process. They matter when end users, meaning people outside your company who use your product or service, can't direct or prompt the model. In that situation, classify each offering in your product. If your Anthropic account team confirms that you have only non-promptable offerings, the Platform Zero Data Retention terms aren't needed for those offerings. Ask the team also how the eligibility check applies, how to separate traffic, and how many user profiles you need.